How an underlying is written depends on what kind of asset it is. A currency pair is entered as an ISO pair like "USDJPY" or "EURUSD". A futures underlying takes the RICROOT form, for example "CL@RICROOT" or "ES@RICROOT", while a stock or index takes the RIC form, for example ".SPX@RIC" or "VOD.L@RIC". These are the formats requested during the input step of `/analyze-option-vol`, the option volatility command in the LSEG Financial Analytics Plugin.